**Where Claude Code configuration goes: one project or all of them**

Some Claude Code configuration belongs to a single project, and some should follow you across everything you work on with one computer. Two directories cover these cases. Settings, instructions, skills and subagents meant for every project on the machine go in your home directory, under `~/.claude/`. Those meant for one project go in that project's own `.claude/` directory.